**Go: right options for "no key" and "different key" on one call?**

*Upgraded to the SDK for Claude API `2026-10-21`. Short answer please.*

For no key, delete `Authorization`. The Go SDK now sends the key there as a bearer value, so deleting `X-Api-Key` no longer keeps it off the request:

```go
// Before
client.Messages.New(ctx, params, option.WithHeaderDel("X-Api-Key"))

// After
client.Messages.New(ctx, params, option.WithHeaderDel("Authorization"))
```

For a different key, pass `option.WithAPIKey(otherKey)`. The older approach, `option.WithHeader("X-Api-Key", otherKey)`, no longer replaces the client's key and results in both keys being sent. If the point of your old deletion was to send only an authentication token, remove the code altogether, since deleting `Authorization` would drop the token.